The model appears in Amazon Bedrock's model list, yet your self-hosted Claude Managed Agents server on the `bedrock` provider refuses to save an agent and reports `model is not supported`. Compare the IDs. Agents name models by their Claude API IDs and the server translates them, but Amazon Bedrock may list a newer model under another ID. If that is the cause, the fix is to map the model ID.